For six months, a podcast production company has been adding to the instructions Claude follows for show notes. Style rules, sponsor wording and sample episodes have pushed the main file to 470 lines, and an editor wants to add more examples.

The file is the `SKILL.md` of an Agent Skill, and Anthropic's guidance is to hold its body under 500 lines for optimal performance. When a Skill nears that figure, its content should be divided into separate files, so now is the time to split.

The team can move the sample episodes to `examples.md` and the sponsor wording to `reference.md`, then point to both from `SKILL.md`. Claude loads those extra files only when it needs them, and the editor's new examples go into `examples.md` without lengthening the main body.